**Review deck keys**

The rule review deck in the code-modernization plugin for Claude Code, opened with `/modernize-review-pane`, is driven by digit keys pressed from an empty prompt. Key `1` confirms the rule on the card, `2` marks it wrong and `3` sends it to discussion. Key `4` goes back, `5` skips, and `6` shows the cited legacy lines. Key `7` takes a verdict back, and `0` closes the deck.